**Scope of permission answers given to background subagents**

A background subagent in Claude Code runs alongside your work and surfaces every permission prompt in your main session. If you answer one of those prompts with a choice that lasts beyond that single tool call, such as a grant for the rest of the session, Claude Code applies your answer to the whole session. Your main conversation is included, so the grant isn't confined to the subagent that asked.